If you copy an SDK worker example into a production session container for a self-hosted Claude Managed Agents server, check which credential it expects. That container holds the work item's secret, valid for a single session, and `ANTHROPIC_ENVIRONMENT_KEY` is deliberately absent from it. Code that reads the environment key therefore won't work there without modification. This applies to Anthropic's documented samples titled "Run the SDK worker inside the sandbox".